**Q: Can someone paste a full curl command for getting a thread's events from Claude Managed Agents on Bedrock? I just want to test from my terminal.**

This command calls the beta List Session Thread Events endpoint on Amazon Bedrock:

```bash
curl https://bedrock.$AWS_REGION.amazonaws.com/anthropic/v1/sessions/$SESSION_ID/threads/$THREAD_ID/events \
    -H 'anthropic-version: 2026-10-21' \
    -H 'anthropic-beta: managed-agents-2026-04-01' \
    --aws-sigv4 "aws:amz:$AWS_REGION:bedrock" \
    --user "$AWS_ACCESS_KEY_ID:$AWS_SECRET_ACCESS_KEY" \
    -H "x-amz-security-token: $AWS_SESSION_TOKEN"
```

Set six shell variables before running it: `AWS_REGION`, `SESSION_ID`, `THREAD_ID`, `AWS_ACCESS_KEY_ID`, `AWS_SECRET_ACCESS_KEY` and `AWS_SESSION_TOKEN`. The session and thread IDs pick the thread, and the AWS values are used to sign and authenticate the request with SigV4. A successful call returns a 200 response with the thread's events in a `data` array.